**Comparison: how Path B and Path C1 fall back**

Two paths in step 7 of the `rfq-to-quote` skill, part of Anthropic's Claude for Manufacturing plugin, depend on connector calls that its design-step reference describes as untried. Path B adapts a different part's model on file; its open, save-as-new and untouched-check calls have not been run through the connector, and Claude says so at Gate 3 (the estimator's confirmation stop) when Path B ran. Path C1 reads a STEP file that has no drawing; STEP import through the connector has never been run in the repo, and Claude says so on the line every time.

**Path B falls back to one place: C2, the build from the drawing.** The triggers are a prior model that is not on file, is not found, cannot be opened by the user or holds unsaved changes, a change that no driving parameter controls, a failed regeneration, or a read-back that does not match the drawing. Claude names both paths in one line, for instance *"Path B: PN-4402-A model not on file; built from the drawing as C2."* The estimate is emitted as:

```
geometry_path: C2
origin: built_from_drawing
base_model_ref: null
```

The fallback and its reason become the first entry in `questions_for_estimator`.

**Path C1 falls back through three steps** when the import fails or Fusion is not connected:

1. "C1: STEP read without CAD (unverified)." A STEP file is text, so Claude reads the product name, the units and, where given, overall extents and cylindrical faces' radii, citing file and entity number. Rows are labelled unverified, with `origin: customer_step`, `cad_backend: none` and `document_integrity: not_applicable`. A value the text does not yield is not estimated.
2. A feature list that the estimator enters by hand, `origin: hand_entered`.
3. Skipping step 7, labelled.